The `tools` argument of `client.beta.agents.create` gives a Claude Managed Agents (beta) agent its custom tools. In the Python SDK example below, the list holds one entry of type `custom`, and its `input_schema` requires a string called `branch`. The agent is named Release Agent and uses the model `claude-opus-5-6`.

```python
from anthropic import Anthropic

client = Anthropic()

agent = client.beta.agents.create(
    name="Release Agent",
    model="claude-opus-5-6",
    tools=[
        {
            "type": "custom",
            "name": "deploy",
            "description": "Deploy a Git branch to staging",
            "input_schema": {
                "type": "object",
                "properties": {
                    "branch": {"type": "string", "description": "Branch name"},
                },
                "required": ["branch"],
            },
        },
    ],
)
print(agent.id)
```

The final line prints the new agent's ID, which is kept for creating a session.